`train_score` illustrates when a variant-level number reaches a hillclimb report in the Claude API skill's eval tooling. Taken from `summary.json` and placed in `variants[].metrics` of the v2 state, it is displayed on one condition: no example may carry that metric in its `scores`. Once the metric appears per row, the renderer disregards the per-variant value and computes the aggregate from the example results.